Saving a file can make an earlier identifier stop working without removing anything. In the Claude Compliance API, this behavior belongs to files in the new projects experience. If a client records such a file's ID on Monday and the file is saved again on Tuesday, a Wednesday request with Monday's ID usually gets a 404 Not Found. The file still exists, so that response is not evidence of deletion.